`destination_id` and `workspace_id` are the two path parameters of Remove a Telemetry Destination Workspace, a beta Claude API endpoint. Both are strings. `destination_id` holds the ID of the telemetry destination and has the form `tdst_...`, while `workspace_id` holds the ID of the workspace to remove and has the form `wrkspc_...`. They fill the two placeholders in `DELETE /v1/organizations/telemetry_destinations/{destination_id}/workspaces/{workspace_id}`.